An on-call engineer has a hunch about a customer's complaint and wonders whether an AI tool would only echo it back. One Deepgram incident, told in Anthropic's case study, went the other way. A customer reported a sustained text-to-speech degradation, and a Deepgram engineer pointed the company's incident-response skill at it. That skill is Claude Code with access to Loki and Prometheus. It returned the correct diagnosis: a low-baseline server-side stream error, not an outage. It also supplied the exact client-side fix, reconnect-on-1011. The result corrected the engineer's earlier guess, and the reply went out signed "Sent using Claude."